Judging the quality of both the models and the prompts was one difficulty in the early phase of Scribd, Inc.'s AI metadata project, which eventually settled on Claude. That phase consisted of careful scoping and experimentation, beginning with tests of language capabilities and summarization abilities across various models. The account comes from the person who led it, John Strenio, a Data Scientist on the Applied Research team at Scribd, as quoted in Anthropic's case study.